**Two rules for functions that serve an agent's custom tools**

First, the function's name repeats the tool's name. If a Claude Managed Agents agent declares `"name": "run_tests"` with a `test_path` string input, the Python side defines `run_tests(test_path: str)`. Second, nothing in it may block: slow synchronous work goes through `asyncio.to_thread`, and so does any such work in the approval function `approve()` that you write. A function written this way gets the `@beta_async_tool` decorator from `anthropic` and is passed to the session tool runner in `tools=[...]`.

```python
from anthropic import beta_async_tool

@beta_async_tool
async def run_tests(test_path: str) -> str:
    return "All 42 tests passed."
```